**`disableBundledSkills` in Claude Code**

`disableBundledSkills` is a Boolean Claude Code setting, valid in any settings file (user, project, local, or managed). It is unset by default, so bundled skills load. When it is `true`, Claude Code removes its bundled skills and bundled workflows and hides built-in commands such as `/init` from the model. You can still type those commands. Skills from installed plugins, `.claude/skills/`, and `.claude/commands/` are unaffected.

```json
{
  "disableBundledSkills": true
}
```